After renaming a batch of Claude API keys, a platform engineer at a news site looks through the saved responses and tries to match each one to a key stored in his deployment settings. He is puzzled by two different strings that both seem to identify the key.

The Claude API's Update API Key endpoint, `POST /v1/organizations/api_keys/{api_key_id}`, returns an `APIKey` object, and Anthropic's example shows both strings:

```json
{
  "id": "apikey_01BcDeFgHjKmNpQrStUvWxYz",
  "partial_key_hint": "sk-ant-api03-R2D...igAA"
}
```

This excerpt shows only two of the object's fields. The `id` starts with the prefix `apikey_` and is the key's ID, which is what the `api_key_id` path parameter holds. The `partial_key_hint` is a shortened form of the key, with its middle replaced by three dots. He can compare the hint's visible beginning and ending against his stored keys.